**Timeouts and no automatic retries for a customer token refresh**

A refresh token that is resent too late ends a customer's link in Claude Platform Linked billing, a Claude Platform OAuth beta feature. For that reason, the HTTP call that carries the token in Anthropic's Python sample has fixed time limits and no automatic retry mechanism. Reaching the token endpoint may take up to 2 seconds, and the wait for a response may take up to 10 seconds. Both limits are expressed in one timeout object from `httpx2`, the library that arrives with the Anthropic SDK.

```python
import httpx2

TOKEN_URL = "https://auth.claude.com/v1/oauth/token"
# request: the JSON body of the refresh
response = httpx2.post(TOKEN_URL, json=request, timeout=httpx2.Timeout(10, connect=2))
```